**Q: Why bother running an eval after cutting prompt size? Token counts already show the Claude API request shrank.**

A: Token counts describe one request, and what you pay for is the completed task. When you defer context, for example by moving a reference document out of the prompt prefix and behind a tool, the model may spend discovery turns fetching what it previously read inline. Those turns can eat the saving, and quality can move too. On the workload in Anthropic's cookbook, wrapping the manual in a tool matched the cost of the configuration with explicit cache breakpoints and lost accuracy. A smaller prefix is therefore no guarantee of a cheaper task, and each such change needs validating against your eval.